Gus runs the help desk at a public library, where adults often bring him their tech puzzles. A patron who has been asked to prove her age for Claude wants to know her choices before she begins.

Gus lists the three accepted methods for confirming that a Claude user is 18 or over. The first is facial age estimation, in which the user takes a selfie and the provider's technology estimates their age. The second is ID verification, in which the user photographs an ID such as a passport and uploads it. The third is Yoti's Digital ID app, from which someone who already has the app shares a verified "over 18" attribute. Gus adds that the available options may vary, so she may not be offered all three.